# Two commands before a Rust chat bot can talk to Claude

Someone running a tabletop role-playing community wants a small Rust bot that summarizes each session's chat log. The program so far is plain synchronous Rust with no async runtime, and the author is unsure which crates to pull in.

Two are needed. The Anthropic Rust SDK, published as `anthropic`, provides access to the Claude API. Because that library is async, it is installed together with Tokio, a runtime for async Rust:

```bash
cargo add anthropic
cargo add tokio --features macros,rt-multi-thread
```

The Tokio command turns on two features, `macros` and `rt-multi-thread`. With both crates added, the bot's entry point is written as an async `main` function marked `#[tokio::main]`. The toolchain must be Rust 1.94.1 or later. Since the SDK is in beta, minor releases before 1.0 can bring breaking changes.